**We use Mixpanel dashboards and replays a lot. Am I right that the Claude connector has a tool for creating a dashboard, and what else is there for queries and reports?**

You are right: Create-Dashboard is one of the tools on the Mixpanel connector's listing in the Claude marketplace. It sits with two other dashboard tools, List-Dashboards and Get-Dashboard. Queries are covered by a pair, Get-Query-Schema and Run-Query. Reports have one tool, Get-Report, and replays have one as well, Get-User-Replays-Data. That makes seven tools for queries, reports, dashboards and replays, out of the 20 that the connector provides in total.